An agency builds chat widgets for online shops, each in whatever language the client uses. A new widget design depends on two experimental Claude features in the same request, and the team wants one cheat sheet.

The Claude API calls these features betas. With a Claude SDK, each beta name is listed as its own item, and the SDK sends the `anthropic-beta` header. The syntax by language is:

| Language | Syntax |
| --- | --- |
| Python | `betas=["feature1", "feature2"]` |
| TypeScript, Ruby | `betas: ["feature1", "feature2"]` |
| PHP | `betas: ['feature1', 'feature2']` |
| C# | `Betas = ["feature1", "feature2"]` |
| Go | `Betas: []anthropic.AnthropicBeta{"feature1", "feature2"}` |
| Java | `.addBeta("feature1").addBeta("feature2")` |
| Rust | `.betas(["feature1", "feature2"])` |

Here `feature1` and `feature2` stand for the exact names in each feature's documentation. Java chains one call per name, while the others take a list.